**Q: My script only calls the Zoom REST API and never listens for anything from Zoom. I assumed every Zoom app has to set the webhook secret anyway. True?**

That assumption is mistaken. The Zoom plugin in Anthropic's knowledge-work-plugins repository includes a REST API environment variables reference, and it lists `ZOOM_WEBHOOK_SECRET` as required only if the integration receives events. The key's purpose is signature validation for webhook events, so a script that receives no events doesn't need it. Should you later start receiving events, the value is in Zoom Marketplace -> Event Subscriptions -> Secret Token. `ZOOM_CLIENT_ID` and `ZOOM_CLIENT_SECRET` are the keys the reference requires without conditions.